Deleting a transcript is your action to take: until you do, the record of what a Claude Managed Agents agent did keeps existing. Running the tools in a self-hosted sandbox (beta) on your own machines does not make that record go away by itself. The reason is the nature of sessions, which are stateful resources. Apart from self-hosted Managed Agents under Legacy ZDR, these sessions fall outside zero data retention (ZDR) eligibility.